After a `session.error` caused by an invalid `web_search` or `web_fetch` setting, a Claude Managed Agents session sits `idle` and needs three actions. First, send a session tools update that corrects the setting in the affected session. Second, update the agent with the same correction, so that new sessions receive it. Third, send a new `user.message`, since the session does not retry by itself.